**Do the beta files and skills clients hit different URLs?**

*I assumed moving from `client.files()` to `client.beta().files()` in the Anthropic Rust SDK would mean new endpoints and new parameter structs. Same worry for skills.*

The endpoints, method names and parameter type names match. `upload(FileUploadParams)` is `POST /v1/files` on both files clients, and `create(SkillCreateParams)` is `POST /v1/skills` on both `client.skills()` and `client.beta().skills()`.

What changes is the return types, which gain a `Beta` prefix on the beta side. You get `BetaFileMetadata` in place of `FileMetadata`, `BetaSkill` in place of `Skill`, and likewise `BetaDeletedFile` and `BetaDeletedSkill`. File `download` is the exception, because it returns `ByteStream` on both clients.